**Handover memo: changing who runs the Search workspace**

Priya is leaving the Search project and Daniel takes over its workspace in our Claude Platform organization. A workspace is the compartment that holds this project's API keys and resources. Membership is an organization-level matter handled by the Admin API, so Search's own workspace-scoped key can't make these changes. Use an Admin API credential.

Daniel is already a member. This Python script, written with the Anthropic SDK, promotes him and then takes Priya out of the workspace. Replace the placeholder user IDs with real ones.

```python
import anthropic

client = anthropic.Anthropic()
search = "wrkspc_01JwQvzr7rXLA5AGx3HKfFUJ"

promoted = client.organization.workspaces.members.update(
    "user_...",  # Daniel
    workspace_id=search,
    workspace_role="workspace_admin",
)
print(promoted.user_id, promoted.workspace_role)

removed = client.organization.workspaces.members.remove(
    "user_...",  # Priya
    workspace_id=search,
)
print(removed.user_id)
```

Both calls lead with the person's `user_` ID and name the workspace through `workspace_id=`. When a new hire joins later, `members.add` reverses that order: the `wrkspc_` ID comes first, followed by `user_id=` and a `workspace_role` such as `workspace_developer`. Responses from `add` and `update` include `user_id` and `workspace_role`, and the removal response includes `user_id`. Check Priya's organization role first, since organization admins and billing members can't be removed from workspaces while they hold those roles.

Someone proposed archiving Search and giving Daniel a fresh workspace. Please don't. A call to `client.organization.workspaces.archive("wrkspc_...")` is permanent. In a matter of seconds, every Developer API key created for Search would be archived, and our organization-scoped keys could no longer act there. The call returns the workspace with an `archived_at` value, and nothing reverses it.